A helper function in a penetration-test reporting tool builds model names by gluing a vendor prefix onto a base string, with a different prefix for each cloud. Its author, at an organization verified through Anthropic's verification programs, guesses that Microsoft Foundry and Google Cloud each want their own spelling for Claude Mythos 5.1.

They don't. One unprefixed model ID covers four platforms:

| Platform | Model ID |
| :--- | :--- |
| Claude API | `claude-mythos-5-1` |
| Microsoft Foundry | `claude-mythos-5-1` |
| Claude Models on Google Cloud (Google managed) | `claude-mythos-5-1` |
| Claude Models on Google Cloud (Anthropic managed) | `claude-mythos-5-1` |

The helper should return the plain string for all four. Prefixes are needed only in its Amazon Bedrock branches, where the IDs differ. Knowing the ID doesn't grant access, since Claude Mythos 5.1 is limited to verified organizations.